A new security analyst, Benedikt, is reading through issues closed before he joined and wants to know whether each was repaired or waved off. He also wonders why the open ones have no such explanation.

In Claude Security, in beta for users on Claude Enterprise plans, two fields are shown only if a finding was resolved: Resolution and Triage note. Open findings display neither. The Resolution is one of three kinds: Marked fixed, Fixed by a merged pull request, or Dismissed. A finding can be dismissed as a false positive, an accepted risk, a duplicate, or for another reason. The Triage note is optional, so some resolved findings have none. By reading Resolution, Benedikt can separate the findings that were fixed from those dismissed, and see the grounds for each dismissal.